**Which time limit wins when chats and projects have different ones**

An organization may choose one length of time for storing chats and another for storing projects in Claude. The two settings do not carry equal weight: the project value overrides the chat value. This order of precedence is part of the custom data retention controls offered to Claude Enterprise plan customers, under which data that passes its retention period is deleted permanently.